# Specification: an outcome column for a Claude Tag API audit log

A change log for the Claude Tag API (beta, Claude Enterprise organizations only) should record whether each failed write took effect. This specification defines three values: *not applied*, *done* and *unknown*.

**Record *not applied*** for a `409`, because the API made none of the requested changes. Two cases are exempt and appear under *unknown*.

**Record *unknown*** in these cases:

1. A Slack channel setup request returns `409` with `slack_channel_set_up_settings_conflict`. The channel might have been set up.
2. A reply mode change returns `409` on a channel shared across workspaces of a Slack Enterprise Grid. Read the channel to settle the value.
3. A change returns `503`. The response doesn't say whether the change was stored. On a setup request it carries no error code, and the channel might already be set up.

**Update *unknown* to *done*** when the resend after a `503` answers the question:

- Adding a credential or domain entry to a Claude Tag Bundle returns `credential_already_exists` or `domain_already_exists` if the first attempt was stored.
- A resent `DELETE` returns `404`, so the resource is already gone. For a credential, list the Bundle's credentials first and look for the same name and hosts. Replacing a secret in claude.ai gives the credential another ID, so the old ID returns `404` even though nothing was deleted.

**Limit of the column.** It can't show every overlap with other writers. An uncoded `409` arises only when something else changed or removed the resource while the request ran. A change that finished between your read and your write produces no `409` at all. A `409` that holds an error code is handled by looking that code up.